**Why a longer maximum session duration doesn't help in Claude Tag**

An admin who raises an IAM role's maximum session duration to give Claude longer-lived AWS credentials will see no change. When Claude Tag's federated agent access signs Claude in to the role, the exchange never requests extra time, so the role's higher maximum goes unused. The limit that applies is the role session limit for federated AWS roles, which is fixed at 1 hour.